A trade study should reflect every design that was actually tried, including those that did not work. When a failed or skipped CAD variant vanishes from the record, nobody can tell it apart from an option that was never considered, and the reported range of designs shrinks below what was really explored. For that reason, failed and skipped variants keep their rows in the variant manifest produced by design-space-explore, a skill in Anthropic's Claude for Manufacturing plugin.